**Q: A handoff note says our Claude API Priority Tier commitment is a "24-month term." Should I trust that?**

Check it against the contract, because 24 months isn't one of the durations. A Priority Tier commitment, the reserved input and output tokens per minute that get prioritized handling on a specific model version, runs for 1 month, 3 months, 6 months, or 12 months. Those four are the complete set. The date worth finding is the contract end date: organizations with an existing commitment can continue using Priority Tier through that date, and Anthropic no longer sells new commitments because service tiers are legacy. If you'll need guaranteed capacity after it ends, contact Anthropic sales.